Product descriptions and expense categorization are non-promptable offerings on Claude Platform, which classifies products built on Claude as promptable or non-promptable by what end customers can do. For product descriptions, end customers browse a catalog and see descriptions written from the developer's product data. For expense categorization, end customers submit a transaction and get back a category from the developer's list. The reason given for both classifications is the same: fixed output.